**`$.session.messages({ id })`**

`$.session.messages({ id })` is a call for mods, the plugin code that extends Claude Code. Claude Code 2.1.333 (November 30, 2026) added two uses for it. It reads the running session's rows since the last compaction, each row with a handle. For mods in terminal sessions, it also reads another saved session of the project.

```
$.session.messages({ id })
```